A `gcloud` access token, a project and a workspace ID are the platform-specific inputs in this curl request for an agent's versions in Managed Agents (beta). Both identifiers are part of the URL, with `locations/global` between them, and the request sends no workspace header:

```bash
curl https://claude.googleapis.com/v1/projects/$ANTHROPIC_GOOGLE_CLOUD_PROJECT/locations/global/workspaces/$ANTHROPIC_GOOGLE_CLOUD_WORKSPACE_ID/invoke/v1/agents/$AGENT_ID/versions \
    -H 'anthropic-version: 2026-10-21' \
    -H 'anthropic-beta: managed-agents-2026-04-01' \
    -H "Authorization: Bearer $(gcloud auth application-default print-access-token)"
```

That command is the form List Agent Versions takes on Google Cloud (Anthropic managed).